A sports-statistics provider is documenting how far back its internal history viewer can reach for Anthropic access events. The developer pencilled in one cutoff date for everything.

Access Transparency events live in two places with different lifetimes. On the Compliance API Activity Feed they follow the feed's retention, and activities are kept for 6 years. The transparency log (beta), an append-only signed record, never expires. Its entry bundles hold each event's leaf fields, the event fields committed to the log, and those fields last as long as the log does.

The log also outlives the organization: it is kept after the organization is deleted. Anthropic does not delete entries, since removing entries is the very change the log exists to detect. The customer cannot either, because the log's endpoints are read-only and offer no way to delete or amend an entry.